Identifying a user across sessions from a Client View integration takes the same five options as Component View in the Zoom Meeting SDK for Web, while the join call itself differs. The partner-built Zoom plugin in Anthropic's knowledge-work-plugins repository shows `sdkKey`, `signature`, `meetingNumber`, `userName` and `trackingId` (the tracking ID string) all handed to `ZoomMtg.join`:

```javascript
ZoomMtg.join({
  sdkKey: SDK_KEY,
  signature: signature,
  meetingNumber: meetingNumber,
  userName: 'User Name',
  trackingId: 'your-tracking-id-here'
});
```